An airport ground-handling company runs the same deployment on two machines. A dispatcher asked Claude about gate assignments once, got an answer, and the first machine logged it. The second machine logged nothing new.

Verification isn't finished. When an MCP tunnel in Claude Enterprise spans several hosts or clusters, the engineer reads the log of `mcp-proxy`, the tunnel stack's proxy, on each one. On a Docker Compose host, the command is run within 2 minutes of the tool call:

```bash
docker compose logs --since 2m mcp-proxy | grep "request completed"
```

The dispatcher repeats the tool call until every host shows a new line, and the engineer checks `status` for `200` or `202`. One exception applies: if the procedure being followed names the install to test, repeating until each host shows a line isn't required.